A technical writer scripted a Claude Code hook that prints a slash command, hoping Claude Code would execute it after each edit. The command never fires, and she suspects a quoting mistake.

The quoting isn't the problem. Command hooks, which run a shell command at a lifecycle event, communicate only through stdout, stderr and exit codes. They can't trigger `/` commands or tool calls. HTTP hooks, which POST to an endpoint, communicate through the response body instead.

What a hook can do is hand Claude text. Anything returned via `additionalContext` is injected as a system reminder, and Claude reads it as plain text. A slash command placed there is words for Claude to read and is not executed. For work that must always happen after an edit, she can put it in the hook's own shell command.